A developer at a weather startup runs a Model Context Protocol (MCP) server whose forecast tool returns rows of numbers. She wants users to see a chart, and she wants the chart's markup to stay separate from each forecast.

MCP Apps, the optional extension in SEP-1865 (created 2025-11-21, status Final), fits. She declares the chart up front as a UI resource with a `ui://` URI, and the forecast tool references it through metadata. The host, meaning the application that displays the UI, can then prefetch the template before the tool executes, which improves performance. Presentation (the template) stays apart from data (the tool results), which makes caching easier. The UI resource is also open to security review.

Client and server must explicitly negotiate the extension. SEP-1865 records the design as accepted, so the current specification holds the authoritative requirements.